**Q: I'm new to this and ran into the string `"fast_otpm"` while working with Claude workspace rate limits. What kind of value is that?**

`"fast_otpm"` is one of the possible values of `BetaWorkspaceRateLimitType`, the rate limiter type in the Claude API's beta workspace rate limits endpoints. The type has nine possible values in total, and they include `"fast_itpmca"`, `"fast_otpm"` and `"input_tokens_per_minute"`. The API reference writes its definition like this:

```
BetaWorkspaceRateLimitType = "fast_itpmca" or "fast_otpm" or "input_tokens_per_minute" or 6 more
```

The type can affect what a limit counts. For example, `input_tokens_per_minute` counts every input token, including cache reads.